**The weather demo feels contrived. Is there a realistic case where `requestState` in MCP actually earns its place?**

Yes. MCP SEP-2322 (Multi Round-Trip Requests, created 2026-02-03) works through an Azure DevOps tool, `update_work_item`, that moves a Bug work item to "Resolved". Azure DevOps custom rules demand certain fields on certain state transitions: "Resolved" requires a Resolution, and a Resolution of "Duplicate" requires a "Duplicate Of" link. The server gathers these fields through iterative elicitation, meaning it asks the user for input over successive rounds. It accumulates context in `requestState`, an opaque string that the client returns on its next retry. The final update therefore runs without any server-side storage. SEP-2322 is Final and kept as a historical record, so consult the current MCP specification for authoritative requirements.